Success in rolling out Claude Cowork is measured by two things in Anthropic's view: each employee gets more done than they do today, and a clear route exists to the next rung of the adoption ladder. Uniform plugin use is not part of that test. As Anthropic puts it in its guide "Deploying Claude across your organization": "You don't need every employee using the same plugins to call a deployment successful."